**Q: I only sent a few messages in Claude Cowork today and I'm already close to my usage limit. Isn't one message about the same as any other?**

No. Multi-step tasks use more of your usage than quick questions. In a Cowork session you describe an outcome and Claude works through the steps to reach it, such as reading files, using your connectors, and creating documents, so a short request can start a task with many steps. That is why limits can arrive quickly even when you have typed little. You can see where you stand in **Settings > Usage** at claude.ai/settings/usage. To use less, group related work into one task and start a new conversation for unrelated work.